**Q: Our authorization server follows RFC 8252 strictly and ignores the port only for `127.0.0.1`. Is that enough for Claude Code to sign in to our connector?**

Not quite, because `localhost` needs the same treatment. Claude Code declares two redirect URIs in its Client ID Metadata Document, the document describing it as an OAuth client, published at `https://claude.ai/oauth/claude-code-client-metadata`:

```text
http://localhost/callback
http://127.0.0.1/callback
```

Match both with the port component ignored, since Claude Code uses a different ephemeral port per session. RFC 8252 section 7.3 requires port-agnostic matching for the IP-literal form, `127.0.0.1`, which you already handle. Section 8.3 of that RFC discourages `localhost`, but you still have to apply the same port-agnostic match to `localhost` for Claude Code to work with your remote MCP server.